Sizing a small fleet for a data engineering group, Oluwaseun planned one large machine with a single worker program to take Claude Code cloud tasks from everybody at once. He needs to know whether that one program can be shared that widely.

In a Claude Code self-hosted environment (public beta on Team and Enterprise plans, off by default), that program is the runner, which executes sessions on hosts inside the organization's network. One runner can execute several sessions at the same time, up to its configured capacity, each as its own Claude Code process.

A runner serves only one owner at a time, however. It locks to that owner when it claims its first session, so checked-out code never mixes between owners. Spare capacity on a locked runner doesn't go to another owner's sessions, and Oluwaseun should plan more than one runner to serve several owners concurrently.